The `section` component is a layout component of Zoom Team Chat message cards that groups other components together. The Zoom plugin's message card reference, in Anthropic's knowledge-work-plugins repository, places the grouped components in a nested array named `sections`. A colored sidebar is optional, and its color is set by giving `sidebar_color` a hex value.

```javascript
{
  "type": "section",
  "sidebar_color": "#3b82f6",      // Hex color
  "sections": [
    { "type": "message", "text": "Grouped content" }
  ]
}
```